**What do I request to pull Zoom Phone usage and billing-type reports?**

Each report has its own read scope. The granular OAuth scopes reference in the Zoom plugin for Claude (anthropics/knowledge-work-plugins) lists four endpoints in the Zoom Phone Reports group. The SMS/MMS charges usage report uses `phone:read:sms_charges`, the fax charges usage report uses `phone:read:fax_charges`, the call charges usage report uses `phone:read:call_charges`, and the operation logs report uses `phone:read:operation_logs`. All four are listed only with an `:admin` or `:master` suffix, such as `phone:read:fax_charges:admin` or `phone:read:operation_logs:master`. No unsuffixed version appears for any report, and no one scope is shared among the four.